**When an async Claude API call blocks its caller in Java**

An asynchronous call in the Anthropic Java SDK can hold up the thread that made it, or one of the HTTP client's threads. This can happen once every thread for starting requests and running callbacks is occupied, because additional work then executes on whichever thread submitted it. Blocking callbacks are one way to get there. The limit involved is the 64-thread maximum of the client's default completion executor.